**Nobody ever added me to the default workspace in the Claude Console. How would I create a key there?**

No one needs to add you, because the default workspace has no member list. Organization developers and admins can create personal keys and workspace keys there.

In other workspaces, roles decide. A workspace key, the legacy Developer API key type that acts as no one, can be created by a Workspace Developer, Workspace Limited Developer, or Workspace Admin in that workspace. Organization admins have the Workspace Admin role in every workspace, so they qualify throughout. For a new integration, skip the legacy type and use a personal or service account key.